The Meeting SDK signature in the Node.js example of the Zoom plugin's `build-zoom-meeting-sdk-app` skill (anthropics/knowledge-work-plugins) is an HS256 JWT, signed with `ZOOM_SDK_SECRET` through `KJUR.jws.JWS.sign` from `jsrsasign`. Its `iat` is the current time minus 30 seconds, and `exp` and `tokenExp` fall two hours later.

```javascript
const KJUR = require('jsrsasign');
const iat = Math.floor(Date.now() / 1000) - 30;
const exp = iat + 60 * 60 * 2;
const header = { alg: 'HS256', typ: 'JWT' };
const payload = {
  sdkKey: process.env.ZOOM_SDK_KEY,
  mn: String(meetingNumber).replace(/\D/g, ''),
  role: parseInt(role, 10),
  iat, exp, tokenExp: exp
};
const signature = KJUR.jws.JWS.sign('HS256',
  JSON.stringify(header),
  JSON.stringify(payload),
  process.env.ZOOM_SDK_SECRET
);
```